ZDR eligibility on Claude Platform is tied to the time you first serve an end customer with zero data retention. An end customer who was eligible then stays eligible, even after coming off Anthropic's eligibility list. This holds unless Anthropic tells you otherwise. Claude Opus 5.6 has a dated rule: the end customer must be eligible when you first serve them with ZDR on or after February 1, 2027.